A default effort of `high` on the Claude API stands out in the current lineup, where Claude Opus 5.6, Claude Sonnet 5.6 and Claude Haiku 5.5 default to `medium`. The model carrying that default pairs it with always-on adaptive thinking, 1M tokens of context, 128K tokens of max output and knowledge that is most reliable through Jun 2026. It bills $8 / $40 per MTok (input / output, per million tokens), and its name is Claude Fable 5.2.